Keeping Claude Code spending inside a Pro, Max, or Ultra subscription takes two actions: turn down the offer to continue on API credits when Claude Code presents it, and wait for the usage period to reset before resuming. The `/status` command shows the remaining allocation. The choice matters because work done after accepting is charged at standard API rates, separately from the plan's price. That offer is Claude Code's API credit option, and the billing decision stays with the user.